**Lookup guide: which hill-climb file answers which question**

A run of `/claude-api hillclimb` leaves a working directory, by default `.claude/hillclimb/<flow>/`, that documents its attempts to improve a Claude-powered app on a fixed eval. Start from the question and open the matching file.

**Where do things stand overall?** Open `narrative.md`. The model writes this executive summary and replaces it after every round, so it describes the current position. A final version is written when the loop ends.

**What does a metric such as `verbosity` mean?** Open `metrics.md`, a free-form markdown rubric that explains the metrics. The full report viewer renders it.

**How did one case do on one repetition?** Go to the folder of the variant in question, whether `baseline/`, `v1/` or a later one. All of them offer the same trio: `results.jsonl`, where each JSON object covers a single case and rep; `summary.json`, the variant's header; and `traces/`, which holds transcripts.

**Which cases are train and which are test?** `_state.json` has them under `train_ids` and `test_ids`. The file combines loop state with report settings, and those two lists are the only parts that it cannot omit. A missing `goal`, `metrics` or `prices` entry is allowed.

**Why was this round named the winner?** Read `goal` and `best` together in `_state.json`:

```json
"goal": {"target": "pass", "direction": "higher", "hold": ["cost_usd"]},
"best": {"round": 1, "test_score": 0.70}
```

This loop wants `pass` to rise while `cost_usd` holds. The winner is selected by that full definition of target, direction and held metrics. The number that the report puts in its headline does not decide it alone.